**Bundling Claude Code extensions into one unit**

Skills, agents, hooks, and MCP servers can be gathered into one directory so that Claude Code loads them together. Bundling them this way makes three things possible: sharing the set with others, installing it across several projects, and publishing it to a marketplace. The directory also carries a manifest, the `plugin.json` file that names the bundle. Claude Code's term for this directory is a plugin.